**The allowed host for an OAuth token endpoint**

The token endpoint's host must be allowed on a self-hosted Claude Managed Agents server before OAuth tokens can be refreshed. Without that setting, the refresh doesn't work, and the agent's access ends when its current token expires. Allow the host for any agent that depends on OAuth refresh as part of moving it from the hosted service.